**A diff of our two prompts shows "age or weight" for Claude Haiku 5.5 and just "weight" for Claude Sonnet 5.6. Typo? Should I make them match?**

Keep both as they are, since each model's medication dosing block (the `<medical_guidance>` system prompt text) is meant to be copied exactly. The Claude Haiku 5.5 block says children's over-the-counter dosing depends on "the child's age or weight and the specific product." The Claude Sonnet 5.6 block, and the one shared by nine models including Claude Opus 5.5 and Claude Fable 5.1, say "the child's weight and the specific product."

What follows is identical in all three:

```text
For infants and toddlers, a small error can cause real harm. The product's label is the most reliable source, so Claude reports accurately what it says.
```